**Reference card: a Python `BashSession` class for Claude's bash tool**

Claude's bash tool (`bash_20250124`) expects the application to run commands in a shell whose state persists. This class supplies one.

```python
import subprocess
import uuid


class BashSession:
    def __init__(self):
        keys = ["ANTHROPIC_API_KEY", "ANTHROPIC_AUTH_TOKEN", "ANTHROPIC_IDENTITY_TOKEN"]
        unset = [arg for key in keys for arg in ("-u", key)]
        self.process = subprocess.Popen(
            ["/usr/bin/env", *unset, "/bin/bash"],
            stdin=subprocess.PIPE,
            stdout=subprocess.PIPE,
            stderr=subprocess.STDOUT,
            start_new_session=True,
            text=True,
        )

    def execute_command(self, command):
        sentinel = f"__CLAUDE_BASH_DONE_{uuid.uuid4().hex}__"
        self.process.stdin.write(f"{command}\necho {sentinel}\n")
        self.process.stdin.flush()

        output = []
        for line in self.process.stdout:
            if sentinel in line:
                break
            output.append(line)
        return "".join(output)

    def restart(self):
        self.process.kill()
        self.process.wait()
        self.__init__()
```

**`__init__`** starts a single long-lived bash process with piped input and output in text mode.

- It launches bash through `/usr/bin/env` with one `-u` pair per credential, so commands that Claude requests inherit none of the three `ANTHROPIC_` variables listed in `keys`.
- `stderr=subprocess.STDOUT` puts error messages into the output at the point where they occurred.
- `start_new_session=True` gives the shell a process group of its own, which lets a timeout kill every child.

**`execute_command(command)`** sends the command followed by an `echo` of a sentinel, a marker string built fresh from a UUID on each call. It flushes stdin, then collects stdout lines until one contains the sentinel. That line is dropped, and the rest come back joined as one string. The marker exists because a pipe to a process that is still alive never reports end-of-file.

**`restart()`** kills the process, waits for it to exit, and runs `__init__` again.

**Known gap:** the class has no timeout, and a complete implementation has to add one.